`videoSDK.initialize(with: initParams)` is the call that initializes the Zoom Video SDK in the Zoom plugin's iOS Session Join Pattern, a Swift example in the Claude plugin for Zoom integrations. It can throw, so it is marked with `try`. The next line makes the enclosing object the SDK's delegate, and both lines run before the session is joined.

```swift
try videoSDK.initialize(with: initParams)
videoSDK.delegate = self

try videoSDK.joinSession(
  sessionName: sessionName,
  userName: userName,
  token: token
)
```